Before wiring up notifications, a developer on a grant-writing assistant drafts a schema for the incoming message and includes a required "new status" property. The first real delivery fails validation.

Her product offers Enterprise Frontier Safeguards (EFS) on Claude Platform, and the `user_profile.program_status_updated` webhook event carries no status. It looks like this:

```json
{
  "type": "event",
  "id": "whe_8c1d3e7a2f9b4d6e0a5c7f1b3d9e2a4c",
  "created_at": "2026-11-20T17:02:41Z",
  "data": {
    "type": "user_profile.program_status_updated",
    "user_profile_id": "uprof_011CZkZCu8hGbp5mYRQgUmz9",
    "id": "uprof_011CZkZCu8hGbp5mYRQgUmz9",
    "organization_id": "org_011CZkZBj9RsYd3wNcHvKq6t"
  }
}
```

The top level holds `type`, `id`, and `created_at`, while `data` holds `type`, `user_profile_id`, `id`, and `organization_id`. The value in `data.user_profile_id` names the customer's user profile. She drops the status property from the schema, passes that ID to `GET /v1/user_profiles/{id}`, and reads the customer's EFS status from `programs.efs` in the response.